Hoping to get a fresh token nearly every minute, a platform engineer named Lena set the cache time for her company's token script to 60 seconds. Her logs now show the script running far less often than she expected during long sessions.

That is how Claude Desktop on 3P treats short cache times for a credential helper, the executable named in `inferenceCredentialHelper` that prints an inference token. When `inferenceCredentialHelperTtlSec` is 120 seconds or less, the app drops its expiry check before each turn. The helper then runs again only when the next session starts, or mid-session when the provider rejects the credential. Setting `inferenceCredentialHelperSilentRefreshEnabled` to `false` turns off that mid-session re-run too.

To have expiring credentials renewed before a turn is sent, Lena sets the TTL above 120 seconds; the default is 3600.